`block.thinking()` and `block.text()` are accessors on `ContentBlock` in the Claude API Java SDK, and neither returns a string. Each yields an `Optional<T>` wrapping the matching block variant, to be handled with `.ifPresent(...)` or `.stream().flatMap(...)`. The string sits one call further in: `t.thinking()` on the unwrapped thinking block, and `t.text()` on the unwrapped text block.

```java
for (ContentBlock block : client.messages().create(params).content()) {
    block.thinking().ifPresent(t -> System.out.println("Reasoning: " + t.thinking()));
    block.text().ifPresent(t -> System.out.println("Answer: " + t.text()));
}
```